# Two layers in an orchestration mode: prompt patterns and execution substrate

Orchestration mode is a session-level switch for a Claude agent. While it is on, the model scouts each substantive task and fans work out to parallel subagents by default. It is not an API parameter. Anthropic's Python example, which runs `claude-opus-5-6` at `xhigh` effort, assembles it from documented features:

- Mid-conversation system messages deliver the mode reminders. Support for them depends on the model and platform.
- The effort value is one of the levels that the Claude API accepts.
- Ordinary tool use covers defining tools, handling tool calls and returning tool results.
- The Anthropic-defined bash tool executes commands locally.

It helps to view the result as two layers. The upper layer is a set of patterns: mode reminders, standing consent written into the orchestration tool's description, journaling of subagent results, and a verification wave in which a second set of subagents tries to refute the first set's findings. The lower layer is the substrate on which those patterns execute.

The example's substrate is minimal by design and suited to local experimentation. Commands written by the model run directly on the host with no sandbox, so sandboxing has to come before the code is adapted for any broader use.

A move to real workloads leaves the upper layer exactly as it is and strengthens the lower one, typically in three separate places. The flat list of subtask strings is extended by sandboxed orchestration scripts, which are short model-written programs run in an isolated interpreter. The local JSON file gives way to durable journaling. Subagent counting, which the example applies to one Workflow call at a time, widens into budget enforcement across the whole session.